**Managing which hosts a Claude Tag Bundle allows or blocks**

To control which hosts a Claude Tag Bundle lets through and which it refuses, an organization can list, create, retrieve, update and delete allow or block entries through the Claude API. These five operations form the Bundle Domains endpoints, found among the beta organization APIs. Listing and creating use the collection path, while the other three work on one entry:

```
/v1/organizations/claude_tag/bundles/{bundle_id}/domains
/v1/organizations/claude_tag/bundles/{bundle_id}/domains/{domain_id}
```